**Q: I just started with Claude Code and I'm clicking "approve" constantly. Do I really have to confirm every single thing it does?**

No. Claude Code has permission modes for exactly this. A permission mode is a setting that determines what Claude may run without pausing to ask you. You make the decision once, by choosing a mode, instead of answering prompts action by action.

Which mode to choose depends on two things: the kind of job you're doing and how much trust you're comfortable extending. Careful hands-on work might call for a mode that asks often, while a task you want to hand off suits a mode that asks rarely. After you pick one, Claude works at that level.